**The download button instead of the product page**

Hobbyists using a 3D-printing helper sometimes paste a model's download link rather than its description page. The link serves a ZIP file, and late in long chats Claude's attempt to read it fails.

The web fetch tool on the Claude API can receive content that is not text, HTML or PDF. For such content, the API estimates whether it fits in the remaining context window, the space left for input in the conversation. If it will not fit, the `web_fetch_tool_result` can be an error:

```json
{
  "type": "web_fetch_tool_result_error",
  "error_code": "content_too_large"
}
```

The helper can detect that code and ask for the description page instead. This check does not apply to fetches made from dynamic filtering, in which Claude runs code to filter fetched content; that feature needs `web_fetch_20260209` or later with Claude 4.6 and later models or Claude Mythos Preview.